Seeing which registrations and renewals are due, which have been filed and which need action is the purpose of the tracker in Anthropic's claude-for-legal IP Counsel Plugin, opened with `/ip-legal:portfolio`. Practices in multi-client private practice, and only those, have a further need to manage matter workspaces. The plugin offers new, list, switch, close and none for that task under `/ip-legal:matter-workspace`.